`.zip` and `.tar.gz` files work as mounted inputs in Claude Managed Agents (beta). The developer mounts the archive as an ordinary file resource, and the agent can extract its contents inside the sandbox using bash. With the Python SDK, the resource entry for an archive that was already uploaded through the Files API looks like any other:

```python
resources = [
    {"type": "file", "file_id": "file_abc123", "mount_path": "/project.tar.gz"},
]
```

The agent finds this archive at `/mnt/session/uploads/project.tar.gz`. On Amazon Bedrock, sessions receive files without the Files API.